# Flag by flag: reading the Azure CLI commands behind Claude CMEK

A customer-managed encryption key (CMEK) for Claude Platform or Claude Enterprise can live in Azure Key Vault. Two Azure CLI commands control what Anthropic can do with it, and this page explains their arguments.

## The role assignment

```bash
VAULT_ID=$(az keyvault show --name <your-vault-name> --query id -o tsv)

az role assignment create \
  --role "Key Vault Crypto Service Encryption User" \
  --assignee-object-id <sp-object-id> \
  --assignee-principal-type ServicePrincipal \
  --scope "${VAULT_ID}/keys/<your-key-name>"
```

- **`--role`** names the permission set. It lets Anthropic read the key's metadata and use the key to wrap and unwrap other keys.
- **`--assignee-object-id`** says who receives the role. Supply the `id` printed by `az ad sp create --id 8635ae1a-3e5d-44e8-a4ed-e0f614466f87`, the command that creates Anthropic's service principal in your tenant.
- **`--assignee-principal-type`** is `ServicePrincipal`.
- **`--scope`** joins the vault's ID, captured in `VAULT_ID` on the first line, to `/keys/` and the key name. The target is the key, not the vault.

This assignment is the final step of preparing the key in the Azure CLI.

## The update for a key you already have

```bash
az keyvault key set-attributes \
  --vault-name <your-vault-name> \
  --name <your-key-name> \
  --ops wrapKey unwrapKey \
  --tags anthropic-org-<ORGANIZATION_UUID>=true
```

- **`--vault-name`** and **`--name`** point to an existing key of a supported type.
- **`--ops`** narrows the key to `wrapKey` and `unwrapKey`.
- **`--tags`** sets the organization tag, using your Anthropic organization ID in lowercase. It overwrites the tags on the current version, so add any others that you need as further `name=value` pairs.

The update runs in the Azure CLI or in Cloud Shell, and it is used in place of creating a new key.